Working with sales leads through Claude involves three tools: `searchLeads` for finding them, `convertLeadToDeal` for turning one into a deal, and `getLeadConversionStatus` for checking on the conversion. The first belongs to a group of four search tools, alongside `searchDeals` for deals, `searchOrganization` for organisations and `searchPersons` for people. These tools are part of the Pipedrive connector, which links Claude to the Pipedrive CRM (customer relationship management system).